# How to Fix a Failing `claude_agent_sdk` Import in a Python Agent SDK Project

The Agent SDK Development Plugin (`agent-sdk-dev`, in Anthropic's `anthropics/claude-plugins-official` repository) creates and verifies Claude Agent SDK applications in Python and TypeScript. For the case where a Python project cannot import from `claude_agent_sdk`, the plugin's README recommends three checks.

1. **Install the dependencies.** Make sure the project's requirements have been installed:

```bash
pip install -r requirements.txt
```

2. **Activate the virtual environment**, if the project uses one.

3. **Confirm that the SDK is installed** by asking pip about it:

```bash
pip show claude-agent-sdk
```

Watch the spelling in the last step. Python code imports the SDK as `claude_agent_sdk`, with underscores, but pip knows the package as `claude-agent-sdk`, with hyphens.

## Checking the application afterward

The plugin includes a verifier agent for Python, `agent-sdk-verifier-py`, which examines an application for correct setup and best practices. It runs automatically after the `/new-sdk-app` command creates a Python project, and it can also be triggered with a request such as:

```
"Verify my Python Agent SDK application"
```

The report gives an overall status of PASS, PASS WITH WARNINGS or FAIL. If warnings appear, the README's advice is to read each specific warning in the report and then consult the SDK documentation references that the report provides. According to the README, warnings do not stop the application from functioning; they mark areas that could be improved.